Dev, a junior engineer at a property firm, has been asked to move the maintenance-ticket MCP server onto the web next month. He fears a rewrite and wants a quick trial on his laptop first.

With the MCP Python SDK, trying HTTP on your own computer means changing only the `mcp.run()` line, which starts the server. One argument selects the Streamable HTTP transport, in which an app connects to the server at a URL:

```python
if __name__ == "__main__":
    mcp.run(transport="streamable-http")
```

Dev then starts the server himself and leaves it running:

```bash
python path/to/server.py
```

It is ready when the terminal prints this line:

```plaintext
INFO:     Uvicorn running on http://127.0.0.1:8000 (Press CTRL+C to quit)
```

At this stage only programs on Dev's computer can reach the server. Hosting it later takes more work, including sign-in and network settings.